**Inventorying AI agents and Claude usage without on-device software**

Without deploying any on-device software, an organization can inventory its AI agents and Claude usage and trace activity to the human, system, or agent behind it. The product for this is KnowBe4 Agent Risk Manager, planned for general availability in November 2026. Excessive agency, unbounded consumption, prompt injection, and sensitive information disclosure are among the risks it detects. It works through the Claude Compliance API, which Anthropic offers to Claude Platform customers and Claude Enterprise plans.